**My parser reads `response.content[0]` as the reasoning, then everything after it as the action. That layout is guaranteed, right?**

It isn't. With adaptive thinking on the Claude API, a response inside a tool loop may hold no thinking block at all. In Anthropic's illustrative inventory example on `claude-opus-5-6`, the first response to a follow-up question is just a `tool_use` block. The thinking block comes first only when there is one. Dispatch on each block's type instead of its position, and the missing block needs no special case. In the Python SDK:

```python
for block in response.content:
    match block.type:
        case "thinking" if block.thinking:
            print(f"[thinking] {block.thinking}")
        case "tool_use":
            print(f"[tool_use] {block.input['id']}")
        case "text":
            print(f"[text] {block.text}")
```

A response without thinking simply never enters the first branch.